Every Monday, a construction firm's project coordinator copies figures from subcontractors' PDF reports into a spreadsheet, a Word summary and a slide deck with resized site photos. A developer automating the chore wonders how many document services must be wired together.

One tool covers it. The Claude API's code execution tool, declared as `{"type": "code_execution_20260120", "name": "code_execution"}`, gives Claude a sandboxed Python 3.11 container whose pre-installed file-processing libraries are openpyxl, xlsxwriter, pillow, pypdf, pdfplumber, python-docx and python-pptx. Claude can read PDFs with pypdf or pdfplumber, build the workbook with openpyxl or xlsxwriter, resize photos with pillow, and produce the summary and slides with python-docx and python-pptx.

The utilities tqdm, python-dateutil, pytz and sqlite3 are installed too, which helps with report dates and time zones. The container has no internet access, so no further packages can be added at runtime.